**What Claude accepts as a starting point for brand assets**

Claude turns several kinds of input into custom brand assets: an idea, a handwritten sketch or a brand document. The output can include QR codes as well as designed materials. Claude captures the user's preferred style across formats, so pieces of different kinds, such as a business card and a flyer, share one look.